**What an action can call in the Claude Agent SDK email agent demo**

Actions in the Claude Agent SDK email agent demo already have the email API (`emailAPI`), `sendEmail`, `notify`, `log`, and two ways to add messages, `addUserMessage` and `addAssistantMessage`. They can also call an agent and await structured output through this TypeScript member:

```typescript
callAgent: (options: AgentOptions) => Promise<StructuredOutput>;
```

An undated proposal for persistent UI state leaves all of those in place and introduces a single addition, `uiState`, with get and set operations for stored data. The interface that holds the old members and the proposed new one is `ActionContext`.